**I figured the sandbox for a Claude Managed Agents session only spins up when the agent first calls a tool. Should I send a dummy message to warm it up?**

There's no need. In Claude Managed Agents (beta), a session is an agent instance within an environment, and that environment's sandbox starts provisioning as soon as the session is created. This happens before you send any event, so the first tool call does not wait on it. Provisioning is separate from doing work, though. A session created without `initial_events`, the optional array of events supplied in the create request, is registered and has its sandbox provisioning, but the agent does nothing until you send a user event with a task.